**`ant auth login`**

`ant auth login` is the sign-in command of `ant`, Anthropic's CLI for the Claude API.

```bash
ant auth login
```

Running it opens your browser. The first time you sign in, you make up to two selections in order. If you belong to more than one organization, you select an organization first. After that, you select a workspace.